`browser_toolset_20260801` declares the browser use tool, which is client-side. Claude issues calls such as `navigate` or `left_click`, and your application executes each one with its own browser automation. Anthropic doesn't run those browser actions. It also doesn't retain page content beyond standard API handling. In this respect the tool differs from the web fetch tool and web search tool, which are server tools that the API runs for you.